ONCALL.md, in the fictional run1-webshop example of Anthropic's oncall-kit, is the standing on-call policy document. It was filled in at the Interview gate, the setup phase in which paging thresholds were set and routing conflicts resolved, and has been amended by pull request since. Its sections cover scope, incident records, incident lifecycle, paging policy, severity norms, deploy windows, the routing tree, alert-rule proposals, a read-only guarantee, status and the weather report, and handoff and sitreps.